`.fallbacksDefault()` enables server-side refusal fallbacks, a beta feature, on the beta `MessageCreateParams.builder()` of the Claude Java SDK. It is paired with `.addBeta(AnthropicBeta.SERVER_SIDE_FALLBACK_2026_07_01)`, which supplies the beta header. A related method, `.fallbacksOfFallbackParams(...)`, takes a list of `BetaFallbackParam` objects so that the caller names the fallback models.

```java
// default fallbacks
.fallbacksDefault()
.addBeta(AnthropicBeta.SERVER_SIDE_FALLBACK_2026_07_01)

// naming the models
.fallbacksOfFallbackParams(List.of(
    BetaFallbackParam.builder().model(Model.CLAUDE_OPUS_4_8).build()))
```